# What a Claude organization data export contains

The organization data export, which Primary Owners of Claude Team and Enterprise plans can request, holds two main things: conversation data and the organization's user data. Two categories are left out: security center attestation data, and the Word, Excel, PowerPoint, and PDF files that Claude creates.

## Artifacts appear as an index

Artifacts are represented by a list in which every entry carries a link. An entry can also carry descriptive details such as the title, description, type, dates, view counts, and the number of people the artifact is shared with.

For shared artifacts, the export records Explore status and labels. It also shows what the organization features and the hearts that users gave, with no names attached. Claude profiles are absent from the organization export, because each person's profile belongs to that person's own export.

## The contents of artifacts stay behind

The export omits an artifact's text, files, saved data, comments, and earlier versions, along with any files uploaded to the artifact. Saved data is in transition: Anthropic is removing it from exports, and an export may still contain it until the change reaches that organization.

## Some artifacts have no entry

Deleted artifacts are not listed. Neither are legacy artifacts, meaning those made in a chat before September 16, 2026. The text of a legacy artifact is usually found in its chat.